**Q: Must I delete a customer's user profile to end Enterprise Frontier Safeguards for them? That feels drastic.**

No, deletion is only one of two routes. On Claude Platform, ending Enterprise Frontier Safeguards (EFS) for a customer you serve involves the eligibility mark on their user profile, and you can take that mark off in either of these ways:

- Remove the mark and keep the user profile.
- Delete the user profile, which removes the mark along with it.

Whichever you choose, the customer's traffic also has to move off EFS. There is one exception to removing the mark: if you'll serve the customer with zero data retention (ZDR), leave it in place, because the same mark covers ZDR. For that customer you only move the traffic.